**My self-hosted Claude Managed Agents settings file has no `console` section. How do I stop the server from serving the web console, and will my agents break?**

Add the section yourself. The server serves the console by default, and this YAML in the settings file turns it off:

```yaml
console:
  serve: false
```

If a `console` section already existed, you would just add the `serve: false` line to it. Restart your servers after saving the change.

Your agents won't break. The self-hosted Claude Managed Agents server stops serving the console webpage, while agents and sessions go on working through the API.